**Can't find or fully manage MCP tunnels in claude.ai**

Being limited to archiving and revoking is the normal state for an organization that has lost the use of MCP tunnels. Seeing no tunnel settings at all calls for different checks. The role must be Owner, the plan must be Enterprise, and the organization's compliance configuration must not exclude tunnels. With all of that confirmed, request access from the Anthropic account team. Both symptoms show up on the **Tunnels** page under **Organization settings**.